To get an Architecture Decision Record (ADR) written or a system design evaluated, users of Anthropic's Engineering plugin type a slash command followed by their topic:

```
/architecture $ARGUMENTS
```

The hint for that argument reads "<decision or system to design>". Behind the command is the skill named `architecture`, defined in `engineering/skills/architecture/SKILL.md` within the anthropics/knowledge-work-plugins repository on GitHub.